A data analyst named Wen has to tell her team lead what her chart-making instructions actually contribute. She is also about to edit them, and she doesn't know which parts matter most.

The answer is in the evals for her Agent Skill. Every test case is run once with the skill and once without it as a baseline, and each output is graded against assertions, verifiable statements such as "Both axes are labeled". Wen should pull out the assertions that pass with the skill but fail without it, because these mark where the skill is clearly adding value. Listing them is only the start. For each one she should work out why the result changed, identifying which instructions or which scripts in the skill made the difference. That gives her team lead a concrete answer.